**Why a Zod-generated schema gets rejected by the Claude Agent SDK**

When a structured output schema declares a JSON Schema version later than draft-07, the Claude Agent SDK rejects it, since draft-07 is what its validation uses. TypeScript developers run into this with Zod, which targets draft 2020-12 unless told otherwise. The fix belongs in the conversion step: give `z.toJSONSchema()` a second argument, `{ target: "draft-7" }`, before handing the schema to the agent.

```typescript
import { z } from "zod";

const Step = z.object({ step_number: z.number(), description: z.string() });

// Draft-07 output, the version the SDK expects
const schema = z.toJSONSchema(Step, { target: "draft-7" });
```